**Q: To guarantee an upper bound on output from Claude Haiku 4.5, which number do I rely on: `budget_tokens` or `max_tokens`?**

Rely on `max_tokens`. With extended thinking, the deprecated Messages API mode in which you set `thinking.type` to `"enabled"`, it is the only hard limit. The `budget_tokens` value is a target that Claude Haiku 4.5 thinks against, not a cap, and the model can finish reasoning far short of it. Take a request with `budget_tokens` of 8,000 and `max_tokens` of 12,000: the 8,000 guides the thinking, and only the 12,000 is enforced as a ceiling.